The compiler is one of the two stages that call Claude in Anthropic's cookbook "Content policy enforcement with Claude". It turns each clause of a written content policy into rules over a field schema, the set of fields that the developer defines. A static validator then checks every rule against that schema, and any problems it finds are sent back to Claude to fix.